Haiku 5.5 holds two distinctions among current Claude models: it is the fastest, and it is the most cost-effective. Those qualities make Claude Haiku 5.5 well suited to routing support tickets, the job of classifying each customer request so that it reaches the right team. Requests to the Claude API identify it as `claude-haiku-5-5`, which Anthropic's Python routing example stores in a constant:

```python
DEFAULT_MODEL = "claude-haiku-5-5"
```